**Decision guide: how `data-consolidate` presents each finding**

In the Claude for Manufacturing plugin, the `data-consolidate` skill joins plant data on shared keys and proposes normalizations, meaning rules that reconcile two spellings of one key. How a finding is presented depends on its state.

**The normalization is still awaiting a yes.** It goes in a bold block headed **DECISION REQUIRED: APPROVE OR REJECT**, placed at the top of both the reply and the data quality report without replacing either. The block gives the exact pair (for example `4471B` to `PN-4471-B`), why it is proposed and its limits, the rows and quantities it touches, what approving and rejecting each do, and the reply asked for.

**The rule is already on the approved list.** It shows as **APPROVED** and is never asked again.

**The rule was rejected.** The records stay unmatched, and the rule is not re-proposed.

**The finding is a duplicate key.** No automatic fix exists, ever. Claude is told to surface both rows and let the user say which is real, never picking one and never summing them.

**The finding is an orphan or a genuine one-sided record.** These are questions rather than formatting problems, so they also have no automatic fix. They are reported with the evidence that bears on which explanation fits.

**Nothing is pending.** Claude says so in one line and leads with the real next action.

Questions with no automatic fix, such as orphans, duplicates and missing units, are kept out of the decision block, and approving the block resolves none of them. Behind all these cases sits one requirement: each mismatch class shows either a proposed correction or an explicit statement that none exists, and applying a fix always needs an explicit yes.